**Where in a Claude smart report do I see what my team mostly uses Claude for, and whether that's also where the money goes?**

Look at the Workstreams section. Workstreams are groups that Claude forms from the sample of transcripts it reads for a Claude Enterprise smart report. This section shows what the group used Claude for most, measured two ways and placed side by side: by sessions and by spend. Comparing them lets you check whether the busiest workstream is also the costliest. Clicking a workstream opens its sessions ranked by cost, and smart reports state cost at list price.